An administrator browsing a Claude Desktop configuration template sees settings labeled by display name, which raises a few practical questions. Which configuration key is behind this label in the ADMX template? Does the setting work in only one mode? Will setting it open Claude Desktop in third-party mode, where the app uses the organization's inference provider? The answers to all three are found in the setting's help text.